**`text_editor_code_execution` result types**

`text_editor_code_execution` is the sub-tool of the Claude API code execution tool that views, creates and edits files. Its three result types each have their own fields:

- `text_editor_code_execution_view_result`: `file_type`, `content`, `num_lines`, `start_line`, `total_lines`
- `text_editor_code_execution_create_result`: `is_file_update`, which says whether the file already existed
- `text_editor_code_execution_str_replace_result`: `old_start`, `old_lines`, `new_start`, `new_lines`, and `lines` in diff format

An edit result looks like this:

```json
{
  "type": "text_editor_code_execution_str_replace_result",
  "old_start": 3,
  "old_lines": 1,
  "new_start": 3,
  "new_lines": 1,
  "lines": ["-  \"debug\": true", "+  \"debug\": false"]
}
```